How much should Claude reason before it answers? The developer of a home-brewing recipe calculator asks this each time she tries another model, and she has been reusing one set of instructions for all of them.

Prompting differences related to thinking, Claude's reasoning ahead of a response, vary by model. Each of these Anthropic prompting guides names its own topic:

- Claude Fable 5.1 (also Claude Mythos 5.1): passing thinking blocks back unchanged
- Claude Sonnet 5.6: reducing thinking
- Claude Sonnet 5.5: running without up-front thinking
- Claude Opus 5.5: prompts written for thinking disabled
- Claude Sonnet 5 and Claude Opus 4.8: effort and thinking-depth calibration

If her calculator prompt was written with thinking switched off and she moves it to Claude Opus 5.5, that model's guide lists exactly this case. On Claude Sonnet 5.6, reducing thinking is the topic to read.